Interleaved thinking, Claude's reasoning between tool calls, is supported on these model IDs: `claude-fable-5-2`, `claude-mythos-5-2`, `claude-fable-5-1`, `claude-mythos-5-1`, `claude-fable-5`, `claude-mythos-5`, `claude-mythos-preview`, `claude-opus-5-6`, `claude-opus-5-5`, `claude-opus-5`, `claude-sonnet-5-6`, `claude-sonnet-5-5`, `claude-sonnet-5`, `claude-haiku-5-5`, `claude-haiku-4-5-20251001`, `claude-opus-4-8`, `claude-opus-4-7`, `claude-opus-4-6`, `claude-sonnet-4-6`, and `claude-opus-4-5-20251101`. Two of them, Claude Opus 4.5 and Claude Haiku 4.5, interleave only with the deprecated extended thinking and the `interleaved-thinking-2025-05-14` beta.